A museum's web developer runs virtual tours through an embedded Zoom meeting, on a page that also pulls in content from other sites. After he turned on the strict isolation headers, some of that outside content stopped loading.

His setup used `Cross-Origin-Embedder-Policy: require-corp`, which may break third-party content that lacks CORS headers. The Zoom plugin in Anthropic's knowledge-work-plugins repository lists an alternative for the Meeting SDK Web, the credentialless method:

```
Cross-Origin-Opener-Policy: same-origin
Cross-Origin-Embedder-Policy: credentialless
```

Only the value of the second header changes. This pair also enables SharedArrayBuffer, the JavaScript shared-memory API behind Zoom features such as 720p sending and virtual backgrounds. The plugin's reference says the credentialless method is more compatible with third-party content and has the same browser support as the `require-corp` method. It is a permanent method, rated best for production sites with third-party content.